Diego built a Python Model Context Protocol (MCP) server for his greenhouse sensors. Every minute, a loop wakes up and asks the client's model to comment on the readings, though nobody asked for anything:

```python
async def background_task():
    while True:
        await asyncio.sleep(60)
        await session.create_message(...)  # NOT ALLOWED
```

This is standalone server push: sampling, meaning a server's request for LLM assistance, started with no client request context. SEP-2260, a Final MCP proposal created 2026-02-16, explicitly prohibits it. The pattern was never explicitly documented or recommended in the first place. Under SEP-2260, `sampling/createMessage` must be associated with an originating client request, for example during `tools/call`, `resources/read` or `prompts/get` processing. Diego needs a different design, such as calling for the commentary inside a tool handler that the client invokes. The current MCP specification reflects any changes made after finalization.